**Briefing: silent Twilio failures and how the Feature Factory addresses them**

*Subject.* The Feature Factory is a development system that Michael Carpenter, Director of Product on Twilio's Programmable Voice team, built with Claude Code. This briefing reports his account from Anthropic's customer Q&A.

*The problem.* Carpenter said that production Twilio applications are challenging even though no single piece is difficult. The surface area is enormous, with dozens of products and thousands of parameters, and failures are often silent. He gave three cases:

- A misconfigured webhook throws no error and simply doesn't fire.
- A call that never connects can show completed status, because the parent call completed even though the child call never answered.
- A recording callback with a relative URL generates an error that Twilio logs in the debugger, "where no one looks."

*The response.* Carpenter designed the system to learn as it goes. Hooks that he built catch new learnings whenever an error occurs, and custom skills capture domain knowledge from every session.

*Reported results.* A self-service IVR (interactive voice response application) that used to take multiple iterations took 5 minutes and one pass, by Carpenter's account. A full AI voice agent that takes pizza orders, complete with recording, transcription and SMS confirmation, took 10 minutes.

*What other developers get.* The accumulated learning ships as a Claude Code plugin. Carpenter described it as packaging hundreds of hours of Twilio knowledge, so that any developer using Claude Code with Twilio benefits from everything the system has learned. Anthropic's Q&A puts the number of API tools in the plugin at 425.